**Date-window mismatches in the data-consolidate skill**

When two datasets are joined on a key, some rows find no partner. The data-consolidate skill in Anthropic's Claude for Manufacturing plugin sorts these failures into eight mismatch classes. Class 7, the date-window mismatch, arises when two data sources cover different date ranges.

The skill's reference file illustrates it with a production export covering 1–31 August joined to an ERP pull covering 1 August to 3 September. Records dated in the days that only one side covers have no possible partner. The reference calls this "a coverage problem, not a data problem."

Detection happens before the join. The skill compares each data source's coverage window, and any activity record dated outside the intersection belongs to Class 7 and to no other class. Open commitments and reference history are treated differently: they are not windowed the same way, and falling outside the window never makes them Class 7. The rules for each entity are in `join-keys.md`, under *Date windows by entity*.

Claude is told to check this class before reporting any other, because a window gap manufactures apparent mismatches across every key at once and explains most large mismatch counts. Under the plugin's shared `absent-is-not-zero.md` rule, data sources whose windows do not overlap meaningfully are not joined at all.

The skill proposes two ways to resolve a date-window mismatch and leaves the choice to the user: narrow the join to the overlapping window, or wait for the next export and re-run. With either option, Claude is to report the overlapping window explicitly, since every total reported below it is scoped to that window.